A Claude Code agent assigned to one Slack channel can be given access to another. To see whether that grant lets the agent post messages as well as read, check the `can_write` boolean on the activity that the Claude Compliance API logs for it. That activity is `ccr_agent_slack_access_scope_created`, available from `GET /v1/compliance/activities`. It identifies the agent in `agent_id` (like "cagt_01HX..."), the workspace in `slack_team_id`, and the channel in `slack_channel_id`, which is left empty when the whole workspace is covered.